`traces.max_content_bytes`, the per-span content size limit shown by the Anthropic Terraform provider's `anthropic_telemetry_destination` data source, is not discarded when a destination's `traces.content_mode` is `metadata_only`. The telemetry destination keeps the value it has. The limit takes effect once `content_mode` is `content`.